Lucía, a finance manager at a freight company, receives a credit application from a small trucking outfit. She suspects it is connected to a larger group and wants to see who owns it and which other businesses are tied to it before she signs off.

D&B Finance Analytics, listed in the Claude marketplace, can be used to analyze ownership and corporate linkage, meaning a company's ownership structure and the entities related to it. The listing's example prompt is: "Show the ownership structure and related entities for [Company Name]." Lucía replaces the bracket with the applicant's name and asks it in Claude. Among the five tools the listing names is `get_company_ownership_tree`. Using D&B Finance Analytics requires a D&B Finance Analytics license.